A diff and a rationale should accompany every variant other than the baseline in a multi-variant eval built with the claude-api skill. The full eval viewer presents them in a diff drawer, reached by clicking the variant's row in the Summary table. If the drawer opens with nothing inside, the cause is on disk: that variant lacks its `change.md` / `change.patch` files.